An IT administrator named Kofi keeps an inventory of the add-ons his colleagues use with Claude, and for each one he records every tool by its exact name. A deal team has asked for Meridian AI, the Claude marketplace plugin that queries a firm's deals, companies, documents and more, so he needs the full set.

The Meridian AI listing shows 13 tools:

```
get_report_data
list_filter_attributes
search_companies
search_deals
search_document_content
search_documents
search_emails
search_interactions
search_meetings
search_notes
search_people
search_reports
whoami
```

Kofi copies the names as written, in lowercase with underscores, and counts them to confirm the total of 13. He enters `search_documents` and `search_document_content` on separate lines because the listing gives them as two tools, and he does the same for `search_reports` and `get_report_data`.